**Q: Part of our product executes code that we don't fully control, and that code calls Claude for one customer at a time. Which credential fits this under Linked billing?**

Use that customer's own OAuth access token. In Linked billing, the Claude Platform beta in which customers pay for your product's Claude usage through their own Claude organization, this is the billing route for code outside your full control, such as an agent in a sandbox. A customer's access token can bill only that one customer, whereas the operator service account is the account that bills your linked customers in general.

An app that bills with customers' tokens needs **Offline access** turned on, on the app's **Permissions** tab in the Claude Console. That setting lets you request refresh tokens, which replace access tokens that expire within 1 hour.